An operations engineer at a food delivery startup ships every service's output to a central log system that expects structured records. The process running the team's menu-update agent prints plain lines, so he wrote regular expressions to split them into fields.

The `ant` CLI worker, which runs sessions for a `self_hosted` environment in Claude Managed Agents (beta), has a flag for its log output format. `--log-format` defaults to `text`, which explains the plain lines. For structured log ingestion, set it to `json`:

```bash
ant beta:worker poll --log-format json
```

With that value, the worker emits JSON logs that the pipeline can take in as structured data, and the regular expressions can be retired. Leaving the flag off returns the output to `text`.